Version 5 of Claude Fable and Claude Mythos accepts Opus guidance in the Claude API's advisor tool (beta). With `claude-fable-5` or `claude-mythos-5` as executor, the model that performs the task, the advisor it consults can be `claude-opus-5-6`, `claude-opus-5-5` or `claude-opus-5`. Mythos and Fable 5.2, 5.1 and 5 are also supported, which brings the list to nine. The later versions are stricter: Claude Fable and Claude Mythos 5.1 and 5.2 executors accept no Opus model as advisor.